A clinical trial protocol drafted with Anthropic's clinical-trial-protocol skill needs one place where every short form it uses is spelled out. Claude is told to gather all of them, sort them alphabetically, and pair each with its expansion as "Abbreviation | Full Term" in roughly 30 lines. The sample entries that ship with the skill serve as a model, and Claude must produce a complete list tailored to the protocol at hand. This instruction is Section 10.14 Abbreviations, part of Step 4 (`04-protocol-operations`) in the anthropics/healthcare repository on GitHub.